**I grabbed twenty short chats to test preserved thinking on Claude Opus 5.5. Good enough sample?**

The count is fine, but short chats alone can miss the paths that rewrite history. Preserved thinking binds each `thinking` block to the conversation before it, so a harness that changes earlier content between Claude API requests loses reasoning or gets an error. Where your product has these situations, put at least one of each in the capture set:

- a conversation long enough to trigger compaction or truncation
- a conversation in which a plugin or tool connects mid-session
- a conversation resumed from storage or after a restart

Client-side compaction, a tool list that grows, and a lossy round trip through your own message types are all known ways to break the check.